A middle school department head has an AI-drafted 7th grade English language arts (ELA) lesson and needs to know which scoring sheets to grade it against. In the GitHub repository anthropics/k12-teacher-skills, the rubrics for lesson plans sit in `k12-lesson-plan-creation/rubrics/` inside the `evals` directory.

That folder holds `shared.csv`, the core criteria for all lessons, along with four subject-specific files: `math.csv`, `ela.csv`, `science.csv` and `social_studies.csv`. The order is fixed. An evaluator applies `shared.csv` first and then layers in the file for the lesson's subject, because the subject-specific criteria extend the shared set. For the department head's 7th grade ELA lesson, that means scoring against `shared.csv` plus `ela.csv`. A colleague with a science lesson would follow the same pattern with `shared.csv` plus `science.csv`.